**Reporting that something went wrong with an MCP task**

Two kinds of trouble get separate statuses in the experimental tasks feature of the Model Context Protocol's `2025-11-25` specification. An error in the task's own lifecycle, as distinct from the logic of the request it wraps, is reported as `failed`. An unexpected condition that leaves the receiving party unable to tell what state the task is really in is reported as `unknown`, a terminal fallback to be used only when `failed` plus an error message is not possible. Both definitions come from SEP-1686 (Tasks, created 2025-10-20), preserved as a historical record.